The operations lead at a small architecture studio uses Claude for conversation and general questions. He wonders whether it could instead carry out the studio's own multi-step routines the way a trained colleague would.

Anthropic addresses this question in its on-demand webinar "Agent Skills: Transform Claude from Assistant to Specialized Agent." According to the webinar, Agent Skills turn Claude from a conversational assistant into a specialized agent, one that executes complex, repeatable workflows tailored to a user's specific needs. The webinar calls this idea the Skills mental model: Claude moves from generalist to specialist for particular workflows, and it does so with access to the user's tools and processes. For the studio lead, the webinar's answer is to capture the studio's workflows and expertise in custom skills, which the session teaches viewers to build.